One of Jamal's professors loves changing the facts of a case, another keeps asking whether a rule is wise, and a third grills students on details. He wants practice questions that match each class. The cold-call-prep skill of the Law Student plugin in anthropics/claude-for-legal weights its predicted questions to the professor's style, using the notes in `~/.claude/plugins/config/claude-for-legal/law-student/CLAUDE.md`:

- A professor known for hypo-heavy calls (many hypotheticals) gets more weight on Application/Hypo questions.
- A policy-heavy professor gets more weight on Policy/Theory.
- A fact-heavy Socratic professor, which the skill calls "Socratic 101 Paper Chase style", gets more weight on Facts plus Holding.

The 6-10 questions Jamal drills for each class therefore lean toward the categories which that professor is known to favor.